Workspace management on Claude Platform is available via API and falls under organization management. Three operations act on workspaces themselves: create, list and archive. Membership is covered too, since a workspace's members can be managed via API. The documentation for the workspace operations and for member management is at `https://platform.claude.com/docs/en/manage-claude/workspaces.md`.